Six areas of geospatial development are covered by a single plugin in the Claude plugin marketplace: API key management, address verification, geofences and device tracking, route calculation and optimization, places search and geocoding, and interactive maps. For the interactive maps, the named technology is MapLibre GL JS. A developer working in any of these areas can turn to the Amazon Location Service plugin for help.